**Pairing session: reading type names in a C# app that uses Claude and MCP tools**

*Dana, new to the team, opens a file that uses the Anthropic C# SDK.*

```csharp
using Anthropic;
using Microsoft.Extensions.AI;
using ModelContextProtocol.Client;

AnthropicClient client = new();

IChatClient chatClient = client.AsIChatClient("claude-opus-5-6")
    .AsBuilder()
    .UseFunctionInvocation()
    .Build();

McpClient learningServer = await McpClient.CreateAsync(
    new HttpClientTransport(new() { Endpoint = new("https://learn.microsoft.com/api/mcp") }));

ChatOptions options = new() { Tools = [.. await learningServer.ListToolsAsync()] };

Console.WriteLine(await chatClient.GetResponseAsync("Tell me about IChatClient", options));
```

**Dana:** Did Anthropic define `IChatClient`?

**Ravi:** No, the interface belongs to the `Microsoft.Extensions.AI.Abstractions` library. Anthropic's SDK supplies an implementation, so other libraries that integrate with those core abstractions can work with our client. `AsIChatClient` takes the model ID, `claude-opus-5-6` here, and exposes the `AnthropicClient` through that interface.

**Dana:** Is `AnthropicClient` the only type usable that way?

**Ravi:** `Anthropic.Services.IBetaService` is too.

**Dana:** I expected an adapter between the MCP tools and Claude.

**Ravi:** None is written here. `McpClient` comes from the MCP C# SDK, the `ModelContextProtocol` library, and its tools can be used directly. We list them with `ListToolsAsync`, place them in `ChatOptions.Tools`, and hand the options to `GetResponseAsync`.

**Dana:** Elsewhere in the project I saw three exception names starting with `Anthropic`. How do they relate?

**Ravi:** `AnthropicException` sits at the top, and the SDK's other exceptions extend it. When the Claude API answers with an error response, the SDK throws `AnthropicApiException`. When it can't connect to the API at all, it throws `AnthropicIOException`.